On a hobby project, Ines is happy for any contributor with write access to dismiss automated review threads. At work, she wants no person's click alone to close one. Both setups come from the same setting in Claude Approvals.

On a rule in `.claude/approvals.yml`, the `findings` key says who may close a classifier's findings. Under it, `resolution` takes one of four values:

* A people list, used for every classifier's findings. `resolution: humans` lets people with write access close them, the author included.
* A map of classifier names to lists.
* A list of `{ if, from }` sets.
* `nobody`, where a person's resolve alone leaves the finding open. A classifier can still close its own findings.

For work, Ines writes this on a rule with no `if`:

```yaml
    findings:
      resolution: nobody
```

With `humans`, those users can close findings with nothing fixed.